Installing Claude Desktop on the Windows PCs of a university lab takes several minutes each, and students say that shell commands in tasks are slow to begin. Bruno, the lab technician, knows that his firewall silently discards outbound port 80 traffic.

That rule affects the certificate revocation check for Claude Desktop on third-party (3P). Windows asks DigiCert, at `ocsp.digicert.com`, `crl3.digicert.com`, and `crl4.digicert.com` over HTTP, port 80, whether the certificates that signed the app are revoked. With these hosts blocked, the app installs and runs without the check, and shell commands in tasks can take longer to start. If the firewall drops the connections without an answer, an install can take several minutes.

Where he can, Bruno should allow the three hosts. If he keeps them blocked, he sets the blocking rule to reject connections immediately.